**Our runners don't use Anthropic-managed git. What do I set up so Claude can push a branch and open a PR through the self-hosted Agent Proxy?**

Take a GitHub token without admin rights and add two credentials to a bundle that applies to those runners' Claude Code sessions:

- **Bearer** for `api.github.com`, which covers REST API calls. Claude can make them with `curl`.
- **Basic** for `github.com`, which covers branch pushes. The username is `x-access-token`, and the password is the token.

Should you restrict which methods the credentials permit, `GET` and `POST` both have to remain allowed. The REST route is needed because the proxy, which is in public beta, doesn't carry GitHub's GraphQL API, so `gh pr` commands fail.